A drawing can reference datums in a feature control frame yet never identify which features they are. The sample estimate in Anthropic's claude-for-manufacturing geometry estimate contract meets this with datums B and C. It assigns them from the dimension scheme and asks the estimator to confirm at Gate 3, the review that precedes deriving hours:

```yaml
questions_for_estimator:
  - "Datums B and C are referenced by KC-2 but their features are not identified. Assigned from the dimension scheme: B long side, C short end. Confirm."
```

Those two datums carry `basis: inferred`, while datum A, which the drawing does identify, carries `basis: stated`.